The KMS key that you create together with the bucket for EFS customer-owned storage (Enterprise Frontier Safeguards, in beta, on Amazon S3) serves as that bucket's default encryption key. The data that Anthropic writes into the bucket is encrypted with it. It is not the customer-managed key that you attach to a Claude workspace; the two are separate keys.